Which events a Zoom integration receives depends on which event system it uses, since Webhooks, WebSockets, the Meeting SDK and RTMS (the real-time media connection) do not all supply the same event types. The system therefore has to be picked to fit the use case. The Zoom plugin for Claude makes this point in the pitfalls part of its event-subscription guide, where the assumption that all events are the same is called a misconception.